**Q: I'm new to writing specs for a coding agent. In the build plan template from the riv2025-long-horizon-coding-agent-demo repo, how long should the intro be and what goes in it?**

The `overview` part of `prompts/BUILD_PLAN_TEMPLATE.md` in `anthropics/riv2025-long-horizon-coding-agent-demo` asks for 3-5 paragraphs. That file is the template Claude reads when helping users draft a project's `BUILD_PLAN.md`, and it names four topics for those paragraphs. The first is what the application does and who it is for. The second is the key user workflows and the value proposition. The third is the high-level architecture choice, meaning monorepo versus separate repos and monolith versus microservices. The fourth is how the frontend and backend communicate, for which the template gives a REST API via an environment variable and GraphQL as examples.